**Q: Claude Code's auto mode stopped Claude from running something I actually wanted. Where do I find it, and can I let it through?**

Run `/permissions` and open the **Recently blocked** tab. Auto mode is the permission mode in which a classifier model reviews actions in your place. When that classifier blocks an action, Claude Code lists it on this tab and can also show you a notification. Approve the action there, and Claude may retry it.

One kind of block won't appear on the tab. If the classifier produced no verdict, because a separate safety check refused its request or its response didn't parse, Claude Code blocks the action without listing it under **Recently blocked**.